**An Agent Battle event from rehearsal to prizes: a timeline for the host**

Agent Battle, from Anthropic's `anthropics/cwc-workshops` repository, is a workshop in which Claude Managed Agents drive Minecraft bots and compete for diamonds. The sequence below follows its presenter runbook, `HOST.md`. `EVENT_URL` is the public address of the deployed event server, and `/admin` is the host's web panel on it.

**Beforehand.** The host plays the participant's part once, on their own laptop and disconnected from any corporate VPN, following steps 1-4 of `README.md`. Success means seeing `▸ ready` and finding the bot in the panel's "Connected bots" table within roughly 2 minutes.

**Doors open.** The cast view at `EVENT_URL/` goes on the projector. Until people start scoring, it displays the join QR code and the steps.

**GO.** In `/admin`, the host clicks **Open window** and picks a duration. A score counts only while this scoring window is open.

**During play.** The host has nothing to do, since the board and chat update live.

**Wrap-up.** A click on **Close window** freezes the board for the prize ceremony.

**Between cohorts.** If the results are wanted, **Download backup** comes first. The host then clicks **Reset board** and opens the window again for the next group. The same reset button removes junk or test rows before an event begins.

**Afterwards.** The JSON file from **Download backup** is the final standings. Before prizes are settled, the top three are verified with `harness/verify.py`, replaying the winners' run logs against the scores they claimed.